**Code review nitpick: one teammate writes `"effort": "high"` for our Claude Managed Agents agent, another writes `"effort": {"type": "high"}`. Which one is wrong?**

Neither. Claude Managed Agents (beta) accepts `effort` as a bare level string or as an object with a `type` key. The levels are `low`, `medium`, `high`, `xhigh`, and `max`. What matters is placement: `effort` belongs inside `model`, so `model` has to be passed as an object rather than as a plain ID string. In the Python SDK:

```python
agent = client.beta.agents.create(
    name="Coding Assistant",
    model={"id": "claude-opus-5-6", "effort": "high"},
    system="You are a helpful coding agent.",
)
```

Writing `model={"id": "claude-opus-5-6", "effort": {"type": "high"}}` sets the same effort level.